**Is there a flag I pass to read tags on an archived project?**

*I'm used to APIs that hide archived records unless you ask for them. Using the Python SDK against our Claude Enterprise organization.*

No flag is needed. The Admin API project tag endpoints, in beta for eligible Claude Enterprise organizations, treat an archived claude.ai project like any other, both for reading and for setting tags (labels such as `cost_code`). The ordinary Python call does the job:

```python
client = anthropic.Anthropic()

project_tags = client.beta.organization.apps.projects.tags.retrieve(
    "claude_proj_01KGp4eZNug9ri4kE35RSppq"
)

for key, value in project_tags.tags.items():
    print(f"{key}: {value}")
```

Updates work the same way, through `client.beta.organization.apps.projects.tags.update`. Don't confuse this with an archived tag key or value, which is a separate matter: if you remove a tag whose key or value is archived, you can't set that tag again.